To check an external key config against the customer's KMS, a client sends a `POST` request to the key's path under `/v1/organizations/external_keys/`, with `/validate` appended after the key's ID. Written out in full, the route is `/v1/organizations/external_keys/{external_key_id}/validate`. This method and path together make up Validate External Key, an endpoint in the beta organization API of the Claude API.